A graduate student made a free Claude account in autumn and plans to buy Pro through the App Store on December 26 to finish a thesis chapter. He assumes the holiday extra usage went only to people already paying.

The Holiday 2026 usage promotion, which doubles how far usage goes, looks at when the account was created. People on Pro, Max or Ultra qualify if their personal Claude account existed before December 21, 2026 at 10am PT, even when they subscribe during the offer. App Store and Google Play subscribers are included. For Team and seat-based Enterprise seats, the organization's creation date must fall before that same time, and people who join during the offer still qualify. After he subscribes, the offer can take a few minutes to show. Anthropic may close it to new subscribers early, so waiting carries some risk.